**Manual provisioning of an MCP tunnel: the operator's tasks**

Manual provisioning is the alternative to programmatic access for MCP tunnels on Claude Platform (research preview). Its starting point is always a tunnel created in the Claude Console. From there the operator does three things by hand: gets the tunnel token from the Console, generates a CA and a server certificate, and registers the CA in the Console. The host needs `openssl` 1.1.1 or later for this flow.